**Incident review: an overnight refactoring agent stopped mid-answer on Claude Sonnet 5**

*This is an illustrative scenario.*

**Summary.** A team moved its refactoring agent from Claude Sonnet 4.6 to Claude Sonnet 5 on the Claude API, raised the effort parameter to `xhigh`, and kept its old `max_tokens`. On long jobs, responses were almost entirely thinking, the answer broke off, and each carried:

```text
stop_reason: "max_tokens"
```

**Was the effort choice wrong?** No. On Claude Sonnet 5, `xhigh` (extra high) is the recommended level for the hardest coding and agentic use cases. The default, `high`, balances token usage and intelligence for most work, and `max` gives absolute maximum capability with no constraints on token spending.

**Cause.** The output limit had been tuned for the older model, and two things had changed. First, the agent's requests had no `thinking` field, and Claude Sonnet 5 runs adaptive thinking by default. That thinking counts toward `max_tokens`, and on long tasks it can take a large share of the budget. Second, Claude Sonnet 5 has a new tokenizer that produces approximately 30 percent more tokens for the same text, so equivalent output may no longer fit. That percentage is approximate: content and workload shape determine the actual increase.

**Options.** Either a larger `max_tokens` or a drop to `medium` effort resolves the truncation. The team raised the limit, because `medium` gives up intelligence and these jobs were its hardest.

**Follow-up.** Any job running Claude Sonnet 5 at `high`, `xhigh` or `max` now gets headroom in `max_tokens` for both thinking and tool calls.